Before approving a new planning tool, a head of biostatistics asks a pointed question: when Claude suggests which trial sites will enroll well, what information is it drawing on? She does not want to rely on a list whose inputs nobody can name.

With the Medidata connector in Claude, the service in question is Site Ranking, and it gives Claude access to three kinds of data. The first is aggregated historical operational enrollment data. The second is population/country data. The third is standardized site data. The service takes inputs such as the planned phase and indication and ranks sites by predicted enrollment rate. She can note in her review that Site Ranking is available only to subscribed customers of Medidata's Intelligent Trials/Study Feasibility application, and that their subscription access must match any queries.